**Q: My understanding is that a theme-based pptxgenjs deck can use scheme colors in every single color option. Correct?**

No, a few options take only hex. Anthropic's pptx skill (anthropics/skills) does say to take colors from `const C = pres.SchemeColor`, where `C.text1`/`C.text2` are the theme's `dk1`/`dk2` and `C.background1`/`C.background2` are `lt1`/`lt2`. The hex-only options are `valGridLine.color`, `catGridLine.color`, `shadow.color`, and, on a one-series bar chart, `invertedColors` or more than one `chartColors`. For those, read the hex value from `THEME`, the object that holds the deck's name, fonts and hex colors. pptxgenjs won't complain if you pass a scheme color there; it writes something like `<a:srgbClr val="bg2"/>`. Keep in mind that because these values are hex, they will not follow a later change of theme.